"We couldn't verify your browser" is a message that appears in the browser, not in the add-in, while a member signs in to Claude for Microsoft 365 (Claude for Excel, PowerPoint, Word, and Outlook) in an organization managed from the Enterprise Admin Console. It means the browser check on claude.ai couldn't finish. The admin fixes it by allowing `hcaptcha.com` and `*.hcaptcha.com` on the network, then asks the member to sign in again.